**What is `toolset_name`, and can I ignore it?**

*It turned up on some `tool_use` blocks after I enabled browser use.*

Don't ignore it, because it matters in both directions. The Claude API adds `toolset_name` to calls for members of the computer use toolset (value `"computer"`) or the browser use toolset (value `"browser"`). The block's `name` is then the specific member tool being called, such as `screenshot` or `navigate`. Route these calls on the two fields together.

When you reply, the `tool_result` must repeat the same value that the call carried:

```json
{
  "type": "tool_result",
  "tool_use_id": "toolu_01",
  "toolset_name": "browser",
  "content": [{ "type": "text", "text": "Page loaded" }]
}
```

A member result that leaves out `toolset_name` is rejected.